`IdentityTokenConfig` is how the Anthropic Java SDK is told to run the Workload Identity Federation exchange and refresh loop for the Claude API. Its counterparts are `identity_token_provider` in Python, `identityTokenProvider` in TypeScript, `option.WithFederationTokenProvider()` in Go, `IdentityTokenProvider` in C#, `identityProvider` in PHP and `.identity_token()` in Rust. Where the option accepts a token provider, a Google Cloud workload supplies one that returns a fresh identity token from the metadata server.